**Q: When I test a fold with the single-agent-loop skill, my understanding is that the old subagent's files stay in the repo until I approve. Is that correct?**

That is correct. The skill, from Anthropic's single-agent-loop-kit repository, keeps the old code and prompt files in the repo, unused, so a revert takes one step. What gets scored is the system you would keep, so no model in the tested variant is offered the old path. It is removed from every prompt, tool list and list of targets that names it, in the main agent and in any other subagent. After the person says keep, the old files are deleted. That deletion must change nothing a model sees. If it would, it counts as a change of its own, with its own variant.